A ferry operator's timetable-announcement service calls the Claude API with two credentials, both set up by an engineer who resigns this week. The on-call team wants to know whether announcements will fail once she is gone.

On Claude Platform the answer depends on key type, and both of these survive. The first is a workspace key, a legacy key without an owner, and it continues to work when a user is removed from the workspace. The second is a service account key, which keeps working even if the user who created it is removed.

The service account key has its own failure condition. It stops working in a workspace shortly after the service account itself is removed from that workspace, so the team should leave the account in place while clearing out the engineer's access. A personal key would differ: it is archived when its user leaves the organization.